A trivia-night host wants a tiny Go program that asks Claude one question, prints the answer and exits. It needs no chat history and no tools.

One call to `client.Messages.New` in the Anthropic Go SDK does this. The call takes a context plus an `anthropic.MessageNewParams` holding the model, a token limit and a single user message. The reply's `Content` is a list of blocks, so the program checks `err` and then prints only the blocks that turn out to be text:

```go
client := anthropic.NewClient()
message, err := client.Messages.New(context.TODO(), anthropic.MessageNewParams{
	Model:     anthropic.ModelClaudeOpus5_6,
	MaxTokens: 1024,
	Messages: []anthropic.MessageParam{
		anthropic.NewUserMessage(anthropic.NewTextBlock("What is a quaternion?")),
	},
})
if err != nil {
	panic(err.Error())
}
for _, block := range message.Content {
	if textBlock, ok := block.AsAny().(anthropic.TextBlock); ok {
		fmt.Println(textBlock.Text)
	}
}
```

The type assertion on `block.AsAny()` succeeds only for an `anthropic.TextBlock`, whose `Text` field carries the words.